**Q: Our template has colored boxes describing what goes on each slide. With Anthropic's pitch-deck skill, can the data simply be typed into those boxes and left that way?**

No. The pitch-deck skill in the anthropics/financial-services repository, which populates investment banking PowerPoint templates, treats those as placeholder instruction boxes: colored shapes holding guidance text. Its Final Quality Checklist requires that the final output contain no colored instruction boxes and no placeholder boxes retained with data dumped inside. Each one must be reformatted or removed. For data dumped into such boxes, the skill's listed fix is to delete the colored instruction boxes and create new, properly formatted content. It states the principle this way: "The placeholder tells you WHAT to create, not HOW to format it."